**Starting design work from Claude Code**

Importing a design into a codebase, turning code into a live prototype, and letting Claude take a project from start to finish are all possible for someone who begins in Claude Code and uses Claude Design from there. A request for a design works in a desktop session and in the terminal. For creating, editing, and syncing design projects, Anthropic also provides a command:

```
/design
```